Only seconds had passed since the previous turn, yet a restaurant purchasing assistant crashed while delivering a supplier's quote to Claude. The developer had skipped error handling, assuming recently used conversation storage was safe.

With async tools on a Messages API message thread (beta, header `message-threads-2026-08-12`), recent use guarantees nothing. A continue request that sends a result can return a 404 with the code `thread_not_found`, even on a thread that was just used. Plan for it every time you send a late result, the result of an async call delivered on a later turn. In the Python SDK, read the code like this:

```python
def error_code(e: anthropic.APIStatusError) -> object:
    body = e.body if isinstance(e.body, dict) else {}
    return ((body.get("error") or {}).get("details") or {}).get("error_code")
```

When it equals `thread_not_found`, replay the full conversation, result included, with `thread={"type": "create"}`.